**`CACHE_FILE` and `cache_is_stale()` in a Python Claude Code status line script**

In a Python script for Claude Code's status line, the bar that displays a configured script's output, `CACHE_FILE` is a path in the temp directory named after the session ID from the JSON on stdin. `cache_is_stale()` returns true when that file is absent or older than `CACHE_MAX_AGE` seconds, and only then does the script run git.

```python
import json, sys, os, tempfile, time

data = json.load(sys.stdin)
session_id = data['session_id']

CACHE_FILE = os.path.join(tempfile.gettempdir(), f"statusline-git-cache-{session_id}")
CACHE_MAX_AGE = 5  # seconds

def cache_is_stale():
    if not os.path.exists(CACHE_FILE):
        return True
    return time.time() - os.path.getmtime(CACHE_FILE) > CACHE_MAX_AGE
```